The technical lead at a travel booking startup has a prototype AI agent that works well in demos. His problem is the next step: making it dependable enough for real customers. He wants to hear how other companies got there, and from the engineers who build the tools he relies on.

Code with Claude Tokyo, an Anthropic developer event scheduled for 10 June 2026, listed a topic area for this need: Claude Platform. It covers how teams build production-grade agents on the Claude Platform, meaning agents fit for real use rather than demonstration. The material comes from two groups: the engineers behind the Claude Platform and the companies shipping with it. Claude Platform was one of three topic areas on the Tokyo event page, alongside Research and Claude Code.